Four tools come with the Claude marketplace plugin that lets users question their contracts in Ivo, compare terms and retrieve extracted data with supporting quotes. In the order that the Ivo plugin's listing gives them, the tools are named GetRoomRows, GetRooms, PollPromise and QueryRepository. No other tools appear on that list.